**The Claude Code executable must stay readable for the whole session**

Starting a Claude Code session does not end its need for the program file. The session keeps going back to disk for parts of the executable as work continues, and it crashes if that file can no longer be read. This can happen on network storage, for example when the binary is deleted or truncated under a running session. On Linux, the shell labels this crash a `Bus error`.